When the Anthropic Terraform provider (`anthropics/anthropic`, public beta) lists Claude Managed Agents agents through `anthropic_beta_agents`, the `anthropic-beta` header draws on three places. One value, `managed-agents-2026-04-01`, goes out every time. The provider-level `betas` contribute theirs. Any further header values for this one data source go in its optional list-of-strings argument, which is also named `betas`.

```hcl
data "anthropic_beta_agents" "with_betas" {
  betas = var.additional_header_values
}
```